**I'd assume Claude only skims the relevant part of that long reference file before editing a Word document. Isn't that how the docx skill saves context?**

No. The docx skill in Anthropic's November 2025 article on creating Skills makes reading all of `ooxml.md`, roughly 600 lines, mandatory before Claude edits a document. The instruction is labeled "MANDATORY - READ ENTIRE FILE" and adds: "NEVER set any range limits when reading this file." The file holds the Document library API and the XML patterns for directly editing document files, which is why Claude reads it from start to finish. When the job is redlining, meaning review with tracked changes, the skill also tells Claude to pay special attention to the "Document Library" and "Tracked Change Patterns" sections of that file.